A lawyer who has just joined a software company's in-house team finishes setting up the privacy-legal plugin from Anthropic's claude-for-legal repository. She has no idea what to try first and only a vague sense of what the tool covers.

The plugin's cold-start-interview skill, which interviews a team and writes its practice profile, anticipates this moment. Once the profile is written, it tells Claude to ask "Want to see what I can help with?" and, on a yes, to show a tailored, specific list of what the plugin does best instead of a generic template.

The skill's reasoning is that a single offer solves two problems: the cold-start problem, where the user doesn't know what to do first, and the value-proposition problem, where the user doesn't know what the plugin can do. Had she named a concrete first task during the interview, Claude would skip this step.